Why does the badge on Gabriela's status page always show red? A junior developer at a recipe app company, she compares a value from the Claude API's organization settings with the text "enabled", and the comparison never matches.

The value is nested one level deeper. An example 200 response from the beta Get Compliance Settings endpoint, `GET /v1/organizations/compliance_settings`, looks like this:

```json
{
  "state": {
    "type": "enabled"
  },
  "type": "compliance_settings",
  "access_transparency": {
    "type": "disabled"
  }
}
```

Both `state` and `access_transparency` are objects with a `type` key, not plain strings or booleans. Gabriela has to read the `type` inside `state` to learn whether the Compliance API is enabled. The `access_transparency` object, which shows whether Access Transparency is on, is present only when the request sends `anthropic-beta: efs-2026-10-01` and Access Transparency is available to the organization.